**When an MCP tool's failure looks like a success**

Sometimes a tool's error text reaches Claude while the result still appears to be a successful answer. In that case the result's `isError` field, which marks failed calls, was never set to true. In version 2 of the MCP (Model Context Protocol) Python SDK, this happens when the tool's function hands back its error as a return value instead of raising `ToolError`. The pattern responsible looks like this:

```python
return {"error": "..."}
```

Replacing that line with `raise ToolError("...")` keeps the message and flags the result as failed.